**`MessageAccumulator.message(Class<T>)`**

`MessageAccumulator.message(Class<T>)` converts an accumulated `Message` into a `StructuredMessage`, which automatically deserializes the JSON into your Java class. It belongs to the streaming workflow for structured outputs in the Claude Java SDK. Call it only after `MessageAccumulator` has collected the JSON strings from the whole stream, because the full response has to be accumulated before deserializing. For this schema class, the argument is `BookList.class`:

```java
static class BookList {
    public List<String> books;
}
```